**Worked example: managing several sessions with Claude Code 2.1.287**

Suppose a developer on Claude Code 2.1.287 has several sessions running and wants the one that is working on a database migration.

She opens the agents view and types a name filter:

```
n:migration
```

The `n:<text>` filter, new in 2.1.287, matches session names and tasks. In this release a filter also shows matches inside collapsed sections, so the session appears even though its section is folded, and pressing Enter opens the first match.

The session is in the middle of a turn. She sends it a reply from `claude agents`, and the reply arrives as a queued message, which is how 2.1.287 delivers such replies. A slash command sent during the running turn waits too and runs when the turn ends. `/stop` is the exception to that wait.

While she reads a permission prompt, a second request comes in. It does not cover the first, because 2.1.287 shows waiting prompts oldest first. Had the new prompt carried a countdown, it would still have opened on top.

Later she moves to VS Code, where Claude has started a long command. The extension's "Run in background" option, added in 2.1.287 for a running command or sub-agent, moves it to the background so she can keep working. She also has the Claude in Chrome "Enabled by default" switch on. Since this release the switch connects the editor's own sessions too, and those sessions still ask her before browser actions.